On a parent council, one father proposes that the school simply keep AI out of lessons altogether. A teacher on the council wonders whether that would actually keep children away from it. The RileyBot case study, which Anthropic published about a Claude-powered K-12 assistant, argues that it would not: if schools don't help students use AI safely and productively, students will likely use AI tools on their smartphones with no school oversight. It adds that schools often struggle to find technology built for education instead of retrofitted corporate tools. Adam Webster, RileyBot's architect, put it this way: "Most educational tools aren't built for education. They're just an afterthought - companies build their main product first, then create a school version." RileyBot was designed for K-12 settings specifically.